On the slide for Friday's demo, a developer at a plant-nursery wholesaler has typed "we cut Claude API costs by a third". The figure comes from her sizing exercise for the order-entry assistant, and none of the changes has been run yet.

What she has is a savings ceiling, an estimate of the most that a change such as prompt caching or batch processing could save. Ceilings and expected savings are planning numbers, used to rank changes and to decide which ones deserve testing. Anthropic's published figures that feed them are directional and carry no guarantee. The results are the measurements taken when each change is validated on the assistant's own workload, one change at a time, kept or reverted against the project's eval. Those validation runs spend real API money and need approval first. Until they finish, the slide should present the figure as an estimate.